A team might keep an existing `thinking: {"type": "enabled", "budget_tokens": N}` request (legacy manual extended thinking) running while it tries `thinking: {"type": "adaptive"}` (adaptive thinking) on the same model. That comparison needs a Claude API model that accepts both mechanisms. Claude Opus 4.6 (`claude-opus-4-6`) and Claude Sonnet 4.6 (`claude-sonnet-4-6`) fit. Thinking is off by default on both, so a request with neither setting gets a response without thinking.